Claude's Support team handles issues that come up with Microsoft Entra ID single sign-on (SSO) for Claude. A request should include two items: the organization's Entra tenant ID and a screenshot of its SAML configuration. Support is not where setup values such as the Entity ID, Reply URL (ACS URL), or SCIM credentials come from; those are provided in the WorkOS setup flow in Claude's Identity and access settings.